Under `platform = "bedrock"`, the Anthropic Terraform provider accepts the project in `workspace_id` without checking that it exists in Amazon Bedrock. It also won't create that project, and it won't create IAM roles for Claude Managed Agents on Amazon Bedrock. A nonexistent project surfaces when a run reads or deletes a resource and stops with `Cannot tell whether the resource exists`.

```hcl
provider "anthropic" {
  platform       = "bedrock"
  aws_region     = "us-east-1"
  aws_account_id = "123456789012"
  workspace_id   = "proj_01AbCdEf23GhIj" # existence isn't verified
}
```